**Migration Plan: Moving `ant` Scripts to Claude Models on Google Cloud**

A team runs shell scripts built on `ant`, the Claude API's CLI, and plans to point some of them at Claude Models on Google Cloud (Anthropic managed). The plan has four steps.

**1. Inventory the routing flags.** Search the scripts for `--base-url`, which overrides the API base URL, and for `--workspace-id`. As a global flag, `--workspace-id` takes a `wrkspc_...` value and sends it in the `anthropic-workspace-id` header, for API keys scoped to the organization. Search for `ANTHROPIC_WORKSPACE_ID` too, since setting that variable does the same thing.

**2. Set aside the Admin API commands.** A `--workspace-id` on an Admin API command is a different flag that belongs to the command itself. It identifies the workspace that the command manages, so these matches need separate review from the header-setting ones.

**3. Switch to the Google Cloud family.** For Claude Models on Google Cloud (Anthropic managed), these flags are used in place of `--workspace-id` and `--base-url`:

- `--google-cloud-project`
- `--google-cloud-workspace-id`
- `--google-cloud-location`
- `--google-cloud-base-url`

**4. Check what the remaining scripts send.** Scripts that are not migrating may select a named profile with `--profile`. In the latest version of `ant`, that flag outranks `ANTHROPIC_API_KEY` and `ANTHROPIC_AUTH_TOKEN`, so an exported key does not displace the chosen profile. Confirm the installed version before depending on this order.

During testing, add `--debug` to a command to get its complete HTTP request and response on stderr. When a call returns an error response, `--format-error` controls how it prints and `--transform-error` filters it with a GJSON path.